**Q: Our upgrade runbook for the Claude Enterprise MCP tunnel has a line that says "rotate Beta token." We run release 3.0.0 or later. Keep the line or cut it?**

Cut it. When a tunnel on release 3.0.0 or later still has a **Beta token** on its page in **Organization settings > Tunnels**, that token shouldn't be rotated for an upgrade. Rotating it disconnects the tunnel clients that use the token. What the runbook can keep is the check itself: looking for a Beta token is one of the points to go through before upgrading a tunnel that dates from the research preview. If you find one, leave it as it is and carry on with the upgrade steps.